A change-management consultant is setting usage targets for a client's in-house AI tool and needs real numbers from a large employer for comparison. L'Oréal's internal AI platform, across which Claude was deployed, provides a set. According to the Claude Platform case study on L'Oréal, it reached 15,000 daily unique users, 33,000 weekly unique users and 44,000 monthly unique users. Those users generated 2.5 million messages per month. One condition matters when he cites the message count: it was generated across multiple models, so it describes L'Oréal's platform as a whole and is not a figure for Claude alone. The case study describes these numbers as broad adoption, following L'Oréal's aim of democratizing AI capabilities across its global workforce.